**`access_token` and `expires_in` in a successful federation exchange**

`access_token` and `expires_in` are the values returned when Workload Identity Federation successfully exchanges an Okta JSON Web Token for access to the Claude API. The `access_token` is Anthropic's short-lived token, and it begins with `sk-ant-oat01-`. The `expires_in` value is expressed in seconds. Checking for both is how to verify that an Okta federation setup works.